**With the `ant` CLI, do I have to paste my whole file into the command to count its Claude tokens? That gets ugly with quoting.**

You don't. The message content can reference the file with an `@` and its path. To count `CLAUDE.md` in the current directory:

```sh
ant messages count-tokens --model claude-opus-5-6 \
  --message '{role: user, content: "@./CLAUDE.md"}' \
  --transform input_tokens -r
```

The subcommand is `ant messages count-tokens`. Inside `--message`, the content `"@./CLAUDE.md"` points at the file, and `--transform input_tokens -r` picks out the `input_tokens` value. Claude token counts are specific to a model, so set `--model` to the ID you'll use for inference. The command above counts against `claude-opus-5-6`.